**A Claude Code plugin command failed on a private repository after falling back to HTTPS**

Suppose a Claude Code plugin command fails on a private repository and the output says it was cloning over HTTPS. The fix is a git credential helper holding a token for `https://github.com`. The line that points to this situation reads `SSH not configured, cloning via HTTPS`. That same line can also show up when the command finishes successfully, and then it needs no action from you.